**Where an added Docker Compose host gets its certificate (MCP tunnels, Claude Enterprise)**

A Docker Compose machine that joins an existing MCP tunnel in Claude Enterprise relies on a server certificate and a certificate authority (CA) that belong to another machine. To find that machine, ask which one was deployed earliest. It is also where the setup component ran, except in deployments that bring their own server certificate. That machine is the tunnel's first host, and each machine joining later is an added host.